# Pairing session: folding a project folder into a Managed Agents definition

Two engineers are porting a Python Claude Agent SDK project to Claude Managed Agents (beta).

**Ines:** We have `system_prompt` in code and several `CLAUDE.md` files. Where does all of it go?

**Tomas:** Into one `system` string on the agent. TypeScript's `systemPrompt` maps there too. Our Go service would write `System`, as C# does, and Ruby uses `system_`.

**Ines:** The agent also finds sample data through `cwd` and `add_dirs`.

**Tomas:** Those options, and `additionalDirectories` in TypeScript, refer to local paths. In Managed Agents we upload or mount the files as session resources.

**Ines:** Next is the weather helper.

**Tomas:** It becomes a custom tool in the `tools` list, with a JSON Schema for its input:

```python
agent = client.beta.agents.create(
    name="weather-agent",
    model="claude-opus-5-6",
    system="You are a concise weather assistant.",
    tools=[{
        "type": "custom",
        "name": "get_weather",
        "description": "Get the current weather for a city.",
        "input_schema": {
            "type": "object",
            "properties": {"city": {"type": "string"}},
            "required": ["city"],
        },
    }],
)
```

**Ines:** Suppose we rewrite the prompt next week and dislike the result. Do we ship a revert?

**Tomas:** No deploy is needed. An update that changes the agent creates a new version on the server, and a session can be pinned to a specific one:

```python
session = client.beta.sessions.create(
    agent={"type": "agent", "id": agent.id, "version": agent.version},
    environment_id=environment.id,
)
```

**Ines:** So pinning the newer version promotes the rewrite, and pinning the earlier version rolls it back.

**Tomas:** Correct. The `version` value in that `agent` object selects the definition that the session uses.